Why can the agent still ask for a second opinion? A developer of a chess-coaching app deleted the advisor lines from her Terraform file and applied, yet her Claude Managed Agents coach kept that setting.

That is how the Anthropic Terraform provider treats the `multiagent_20261001` type on `anthropic_beta_agent`, a beta API resource. The type has three settings: `subagents` for handing work to other agents, `workflows` for starting workflow runs and `advisor` for consulting an advisor model. When one of them is removed from the configuration, the agent keeps the value it already has.

Switching a setting off must be explicit. She puts the setting back, writes `disabled = {}` inside it and applies:

```hcl
multiagent = {
  multiagent_20261001 = {
    advisor = { disabled = {} }
  }
}
```

The same form works for the other two, as in `workflows = { disabled = {} }`.